Adapting one page into several versions with Claude Opus 5.5 in Claude Cowork calls for three pieces of required context. The first is the page itself, supplied as a photo, scan or PDF. The second is the set of standards or learning objectives that the materials should map to. The third goes in the prompt: rules for each version, stating how many versions to make, what changes between them and what stays the same.